In the LSEG Financial Analytics Plugin, `/analyze-option-vol` asks the user for four inputs, and only the underlying asset is required. The strike price is optional and defaults to ATM, short for at the money. The expiry date or tenor is optional too, with a default of 3M, or three months. The choice of call or put can also be left out, in which case the command covers both.